An internal organization is where your own team's work uses Enterprise Frontier Safeguards (EFS), as opposed to the organization that carries your customers' traffic. On Claude Models on Google Cloud (Anthropic managed) and Claude Platform on AWS, EFS for an internal organization is not arranged through the Verification Portal. Contact your Anthropic account team for it instead.